**Q: Tier or effort: which one is the more dependable predictor of quality when searching Claude configurations?**

Tier. At the same effort setting, the higher Claude model tier scored better in every measured pair. Raising effort within one tier is only weakly monotone for quality, so it cannot be counted on to lift the score.

The staircase walk, a cost search across a grid with model tiers as rows and effort notches as columns, is built around this asymmetry. It rests on quality rising with tier at fixed effort and never leans on extra effort improving results. The tier regularity is still an assumption on your workload, and where it bends the walk prunes the wrong cells.